Devi manages a large electronics range and has one afternoon to review forecasts. She can't check every item, so she wants to know which ones most deserve her attention.

For teams that plan in TrueGradient, the `truegradient-forecast-risk` skill produces that ordering. It belongs to TrueGradient Planning Analysis, a five-skill plugin in the Claude plugin marketplace. The skill ranks which products, SKUs, variants, categories, brands, channels or regions carry the most forecast risk in TrueGradient. Devi could ask Claude for a ranking by category or by individual SKU.

The ranking doesn't rest on a single measure. It combines stored TrueGradient data for accuracy, bias, volume contribution and `trust_zone`. The plugin's listing states that its skills use final, approved TrueGradient data only, and that the TrueGradient connector from Claude's connector directory is required.